`storeconnect-debug-performance` is a skill in the StoreConnect Agent Skills plugin on the Claude marketplace. Its job is instrumenting StoreConnect Liquid and making it faster. Topics include the web Console, the debug and timer tags, and introspection of drops and records. The skill also addresses how cache keys are designed and invalidated, and what collections and pagination cost.